Staying on a Claude 4 generation model doesn't rule out desktop automation. An application running `claude-haiku-4-5-20251001`, `claude-sonnet-4-6`, `claude-opus-4-5-20251101`, `claude-opus-4-6`, `claude-opus-4-7` or `claude-opus-4-8` is on a supported model. The accepted tool version varies by model: Claude Opus 4.7, Claude Opus 4.6, Claude Sonnet 4.6 and Claude Opus 4.5 work only with `computer_20251124`, which needs a beta header. The feature all six support is the computer use tool.